Error logs for a warehouse staffing tool show occasional 400 responses when a shift manager types a note to Claude during a roster job. The same kind of note goes through at other times.

The roster is an outcome in Claude Managed Agents (beta), a task that the agent revises while a grader scores it against a rubric. The session's state explains the errors. A session that is waiting on the client (`stop_reason: requires_action`) or paused at its budget (`budget_reached`) accepts only settle events. In either state, a steering `user.message` returns a 400, and so does a chained `user.define_outcome` for next week's roster.

The tool should check for these two states and hold the note or the next outcome while they last. Async tools loosen one case: with them, the steering `user.message` is usually accepted at `requires_action`.